**Decision guide: which Claude Code telemetry attribute tells you where a session ran**

Claude Code's OpenTelemetry metrics and events carry several attributes about a session's origin. Choose according to what you need to know.

**You need to follow one cloud session.** Use `ccr.session.id`. It is set on sessions that run in a cloud environment and equals `CLAUDE_CODE_REMOTE_SESSION_ID`. Group or filter on it in preference to `session.id`, which is Claude Code's own session ID and gets replaced by `/clear`. `OTEL_METRICS_INCLUDE_SESSION_ID` controls both and is true unless you change it.

**You need to know which self-hosted environment or runner handled the work.** Use `ccr.environment.id`, which looks like `ccpool_...` and is included when available, or `ccr.runner.id`, the ID of the self-hosted runner running the session. Both require v2.1.341 or later. The runner ID depends on `OTEL_METRICS_INCLUDE_SESSION_ID`, so that one switch governs it together with the two session IDs.

**You need to know where a self-hosted session was started from.** Use `client.platform`, which is included on self-hosted sessions from v2.1.345. Example values are `web_claude_ai`, `scheduled_trigger` and `unknown`.

**You need to know how a session was launched.** Use `app.entrypoint`, after setting `OTEL_METRICS_INCLUDE_ENTRYPOINT=true`, since it is off by default.

| Launch | Example values |
| - | - |
| CLI, SDK or VS Code | `cli`, `sdk-cli`, `sdk-ts`, `sdk-py`, `claude-vscode` |
| Claude Desktop Code tab, outside the cloud | `claude-desktop` |
| The same sessions on a third-party deployment | `claude-desktop-3p` |
| Claude Tag | `claude-in-slack` |
| Cloud | `remote` |
| Cloud, started from Claude Desktop or the mobile app | `remote_desktop`, `remote_mobile` |